Informing a launch approval and granting it are separate acts, and Claude's legal review of a product launch does only the first. The findings, action items and escalations in the review memo feed the decision, but the memo does not itself approve anything. Anthropic's claude-for-legal GitHub repository draws this boundary in the product-legal plugin, where the `launch-review` skill names approving the launch as something it does not do.